**Carrying what finished agent sessions learned into later ones**

A developer who wants new Claude Managed Agents sessions to draw on earlier sessions can distill the finished ones into shared memory. One way is a dynamic workflow that goes through completed sessions and writes the distilled result to a memory store organized like a wiki. Later sessions attach the store with read-only access, and a cron schedule can repeat the distillation nightly. The Claude Cookbook calls this process a dream and builds a small working version in its November 2026 recipe "Dreaming with a dynamic workflow."